**Q: AWS KMS key policy for Anthropic CMEK: to name a workspace, I paste the `wrkspc_` ID, right?**

No, that's the wrong identifier. When an AWS KMS key policy for customer-managed encryption keys (CMEK) names workspaces, it uses their compartment IDs. A compartment ID is a UUID that Anthropic assigns to each workspace for encryption purposes.

The two IDs refer to the same workspace but are separate values. The workspace ID begins with `wrkspc_`, while the compartment ID has the form of a UUID. If the value you're about to put in the policy starts with `wrkspc_`, replace it with that workspace's compartment ID.